Server-side fallback is a beta feature of the Claude API that retries a refused request on another model. It is also in beta on Claude Models on Google Cloud (Anthropic managed). A request opts in through the `fallbacks` field and must carry the beta header `server-side-fallback-2026-07-01`. Ten models support it: `claude-fable-5-2`, `claude-mythos-5-2`, `claude-fable-5-1`, `claude-mythos-5-1`, `claude-fable-5`, `claude-opus-5-6`, `claude-opus-5-5`, `claude-opus-5`, `claude-sonnet-5-6` and `claude-sonnet-5-5`.